# Questions Reps Ask About the Weekly Prep Brief

**What is it?** `weekly-prep-brief` is a skill in the partner-built Common Room plugin, published in the anthropics/knowledge-work-plugins repository on GitHub. It generates a comprehensive briefing for all external calls in the coming 7 days.

**Does it work without a connected calendar?** Yes. In that case the skill tells Claude to ask the rep for a list of upcoming external calls, giving the company name, date/time and attendee names for each.

**Why are some meetings covered more briefly?** Research depth follows priority. Large accounts, accounts with an open opportunity and accounts with renewal risk get full-depth research, while short or lower-priority meetings get 3–4 bullets each.

**What does the template hold for a meeting?** An entry begins with the attendees and the meeting type, such as Discovery, QBR, Renewal or Expansion, with a note if the type was inferred. A Company Snapshot of 4–5 bullets follows, then Attendee Profiles of 2–3 bullets per person and 2–3 Top Signals This Week. This Week's News appears if notable news was found. Recommended Objectives close the entry in 1–2 sentences.

**What does "Limited Data" mean?** The label marks a meeting for which Common Room returned little on the account or attendees. The entry shows only the returned data and any web findings, and it names the gaps so that the rep can check them before the call. Claude is told not to fill the template, and every fact has to come from a tool call.

**Where are edge cases covered?** The file `references/briefing-guide.md` addresses cases such as cancelled meetings and new accounts with no data, along with briefing structure and prioritization logic.